**Q: My Python agent picks up different MCP servers on each teammate's laptop, presumably from their own configs. How can I make it use only the ones I pass in code?**

Set `strict_mcp_config=True` on `ClaudeAgentOptions`. Version 0.1.74 of the Claude Agent SDK for Python added this option. When it is `True`, the CLI uses only the MCP servers passed via `mcp_servers` and ignores project, user and global MCP configurations, so the set of servers is fully deterministic.

```python
from claude_agent_sdk import ClaudeAgentOptions

options = ClaudeAgentOptions(
    mcp_servers=my_servers,  # the servers you define in code
    strict_mcp_config=True,
)
```

Project-level configuration is ignored too, so any server your agent needs must appear in `mcp_servers`.